**Refusals that mention `computed at runtime` or `verify`**

In a worktree-isolated Claude Code session, a command may be refused with a message containing `computed at runtime`, `hands text naming git to a shell`, `verify`, or `verified`. Older releases rejected a command when its text didn't make clear where git would end up running, in addition to rejecting commands aimed at the main checkout. The remedy for these wordings is an update. That behavior belongs to versions before v2.1.345, so installing v2.1.345 or a later release resolves it.